**`503` from the Claude Platform OAuth revocation endpoint**

`503` from `https://auth.claude.com/v1/oauth/revoke` means the request didn't finish, and anything it ended stays ended. In Claude Platform OAuth (beta), retry with backoff, using the same parameters and a new client assertion, the short-lived JWT that authenticates your app. The retry finishes the rest of the work. Its `revoked_connection_ids` list leaves out any connection that the earlier request had ended.